**Q: Finance wants to treat the spend numbers from our Claude apps gateway as the actual bill. Are they exact?**

No, they are USD estimates. After each response, the gateway's usage meter reads the token counts and adds the cost to the daily, weekly, and monthly counters that spend limits are checked against. For billing, reconcile against your provider's usage reporting.

Streaming shows one place where estimation comes in. When a streamed response ends without the final token counts from the upstream, meaning the provider that served the request, the meter estimates the output at about four characters per token.